**What the rebuilt history looks like, and when to leave it alone**

After a paused threshold compaction on the Claude API (beta), Anthropic's Python example shrinks the conversation to a summary turn plus a short tail: an `assistant` message with nothing but the `compaction` block, followed by the last exchange and the newest user message, taken with `messages[-3:]`. Applications with async tools check two things first. Was a tool call running at the block? Does a kept message contain a `tool_result` for an earlier call? A yes to either means retaining the original list, appending the response and continuing.

```python
# kept: messages[-3:] with thinking blocks removed
messages[:] = [{"role": "assistant", "content": [compaction_block]}] + kept
```